A freelance data engineer keeps a tangle of Python scripts for several clients. When she asks Claude for help, she wants it to see which values have the wrong type and to find where a function is defined, instead of working only from the text of the files.

MSApps Python LSP is a plugin in the Claude marketplace aimed at this. Made by MSApps, it gives Claude real-time Python code intelligence through Pyright, a language server. The listing names four capabilities: type errors, go-to-definition, find references and hover. Type errors cover her first wish and go-to-definition covers her second. To get it, she opens the plugin's marketplace page at https://claude.com/marketplace/plugins/msapps-python-lsp and uses the "Add to Claude" button.